**Examples of MCP Working Groups**

SEP-1302, the Model Context Protocol (MCP) proposal created on 2025-08-05 that formalized Working Groups and Interest Groups, names four example Working Groups:

- Registry
- Inspector
- Tool Filtering
- Server Identity

A Working Group pushes forward specific solutions by producing deliverables, in the form of SEPs (MCP proposals) or community-owned implementations of the specification. Because SEP-1302 is Final and preserved as a historical record, its list shows the examples given in the accepted design and does not reflect later changes.